# Troubleshooting: listing work items after a move to AWS or Google Cloud

**Situation.** A call to the beta List Work Items endpoint was written for `api.anthropic.com`, where it sends the environment key as a bearer token. It now has to run on Claude Platform on AWS or on Claude Models on Google Cloud (Anthropic managed), and it still carries the old URL or the old key.

**Cause.** Each of these platforms authenticates the endpoint with its own credentials instead of the environment key, and each has its own URL.

**Checks for Claude Platform on AWS**

- The URL is `https://aws-external-anthropic.$AWS_REGION.api.aws/v1/environments/$ENVIRONMENT_ID/work`.
- The curl signing option reads `--aws-sigv4 "aws:amz:$AWS_REGION:aws-external-anthropic"`, so the region appears both there and in the host name.
- The key pair is passed as `--user "$AWS_ACCESS_KEY_ID:$AWS_SECRET_ACCESS_KEY"`.
- The session token travels in the header `x-amz-security-token: $AWS_SESSION_TOKEN`.
- The workspace is named in the header `anthropic-workspace-id: $ANTHROPIC_AWS_WORKSPACE_ID`.

**Checks for Claude Models on Google Cloud (Anthropic managed)**

- The URL is `https://claude.googleapis.com/v1/projects/$ANTHROPIC_GOOGLE_CLOUD_PROJECT/locations/global/workspaces/$ANTHROPIC_GOOGLE_CLOUD_WORKSPACE_ID/invoke/v1/environments/$ENVIRONMENT_ID/work`.
- The location segment is `global`, and `/invoke` sits between the workspace ID and `/v1/environments`.
- The token header is `Authorization: Bearer $(gcloud auth application-default print-access-token)`.

One difference is easy to miss when moving between the two: AWS takes the workspace ID in a header, while Google Cloud takes it in the path.

**What can stay.** The headers `anthropic-version: 2026-10-21` and `anthropic-beta: managed-agents-2026-04-01` are the same in Anthropic's examples for all three routes. The endpoint defines both headers as optional.